**`eager_input_streaming` on user-defined tools**

`eager_input_streaming: true` is a per-tool setting that takes the place of the `fine-grained-tool-streaming-2025-05-14` beta header when code moves to Claude Sonnet 5.6 from Claude Sonnet 4.5, Claude Sonnet 4, or Claude Haiku 4.5. Add it to each user-defined tool that needs it:

```json
"eager_input_streaming": true
```

Then stop sending the header. On Claude Sonnet 5.6, the header returns a 400 error when it is used with a computer use or browser use toolset.